EMAIL_REQUIRED, REGISTRATION_REQUIRED, LOGIN_REQUIRED and HOST_EMAIL_REQUIRED make up the registration and login group in the Zoom plugin's error-code reference for the Zoom Meeting SDK for Web. Code `3000` EMAIL_REQUIRED means a webinar needs an email, supplied as `userEmail` in the join params. Code `3099` REGISTRATION_REQUIRED is solved by getting the `tk` token from the registration API. Code `3100` LOGIN_REQUIRED asks for a ZAK token so the join is authenticated. Code `3624` HOST_EMAIL_REQUIRED means the webinar needs its host or alternative host, so host credentials are used to start it.